**Our clusters will share a single CA for the MCP tunnel. Should I still ask the Owner for a setup token?**

You won't need one. When several clusters share one certificate authority (CA), a Claude Enterprise MCP tunnel requires one of the two own-certificate options: **Your own server certificate** or **Your own CA**. With either, the Owner skips the step that creates a setup token, so tell them that up front.

To choose between the two, look at the CA key. **Your own server certificate** keeps it out of the deployment, and you issue and renew the proxy's certificate. **Your own CA** places the key in the deployment. The Owner still creates a connect token for your tunnel clients.